Running programs and reading, changing, or deleting files with no prompt each time is something a desktop app built from a Claude artifact can ask for. Because Anthropic does not review these apps before installation, it tells users to grant this only to apps they trust. Eligibility is also restricted: the app must be one the user made or, on Team and Enterprise plans, one made by someone in the user's organization. Claude's "Install as app" feature calls this level "Full computer access."